"If we ship faster, we will break more," a release manager tells his team whenever someone suggests letting AI write code. A colleague challenges him to look at a case where both speed and testing were measured.

CRED, a fintech platform in India, reported both figures in Anthropic's customer story about its use of Claude Code, Anthropic's command line coding tool. On speed, the team said: "Our execution speed has improved by 2x, allowing us to deliver features and fixes faster." On quality, with Claude Code powered by Claude Sonnet 4.0, CRED achieved a 10% increase in test coverage across existing codebases, which the story says led to more robust and reliable software. The streamlined workflow also produced more reliable commits through better solution documentation. These are CRED's reported results, and the coverage figure is tied to Sonnet 4.0.